**Q: My new job in the claude-code-action repo simply can't run in auto permission mode. Do I just disable the hardening check for it?**

No. The CLAUDE.md of anthropics/claude-code-action says not to skip or weaken the check, `.github/workflows/workflow-hardening.yml`. A job that cannot use the egress-firewall runner (`ubuntu-24.04-firewall`) or auto permission mode (`--permission-mode auto`) gets added, with its reason, to the matching exemption table in `.github/scripts/check_workflow_hardening.py`. For your case, note that a job listed in `EXEMPT_FROM_AUTO_MODE` must set no permission mode at all.

Two more rules from the same file apply to your workflow: keep its `permissions:` block minimal, and never print tokens or environment variables in workflow logs.